**`sshHostAllowlist` under `managedSourcesBehavior: "merge"`**

`sshHostAllowlist`, the managed list of hosts that Claude Desktop SSH sessions can connect to, is combined across admin sources when `managedSourcesBehavior` is `"merge"` in your highest-ranked one. Desktop then joins the lists from every admin source and can allow a host that matches only one of them. An empty array normally turns SSH sessions off, but under merging, an empty array in one place can leave SSH sessions on for the hosts another lists.